Reorganizing is the fix for structural failures in an eval hill-climb on a Claude-powered app, such as failures where content exists in the tuned artifact but the model didn't reach it. It can mean consolidating duplicated facts into one table, splitting a monolith file, or fixing the routing. Reorganization takes the place of another content round, since adding more of the unreached content is the wrong response to this bucket.